**Q: The triage memo from the claude-for-legal IP plugin lays out our side nicely, and a colleague wants it quoted to the company we're accusing. I suspect the infringement-triage skill isn't meant for that. Is it?**

Your suspicion is correct. The infringement-triage skill in Anthropic's ip-legal plugin lists "Quote outputs to counterparties" among the things it does not do, with the note "Privileged if the header applies."

The header in question is the work-product header, which the skill tells Claude to prepend to the memo from the `## Outputs` section of the plugin's CLAUDE.md and to apply according to the user's role. The privilege note is conditional: the output is privileged if that header applies.